Handing a customized plugin back to the user requires a single installable file. That file is a zip of the plugin directory carrying the `.plugin` extension, made after every customization is in place. The `-x "setup/*"` flag drops the `setup/` folder, which has no further use at that point.

```bash
cd /path/to/plugin && zip -r /tmp/plugin-name.plugin . -x "setup/*" && cp /tmp/plugin-name.plugin /path/to/outputs/plugin-name.plugin
```

Anthropic gives Claude this packaging command in the cowork-plugin-customizer skill of its knowledge-work-plugins repository.